Specialized analysis does not have to be done by the example Chief of Staff agent itself. In the Claude Agent SDK recipes of Anthropic's claude-cookbooks repository, the agent can delegate that work to two subagents, named `financial-analyst` and `recruiter`. It also has access to financial data kept in the `financial_data/` directory. Both points are stated in a closing reminder to the agent in its context file, `claude_agent_sdk/chief_of_staff_agent/CLAUDE.md`.